**The bucket-holding project for a customer-held EFS bucket**

The project holding Enterprise Frontier Safeguards (EFS) buckets is limited to a single organization's buckets. On Claude Models on Google Cloud (Google managed), where EFS is in beta, a bucket that a platform sets on an end customer's user profile is counted as the platform's. So if some other organization has had EFS buckets in that Google Cloud project within the last 33 days, the end customer should use a separate project. The other organization could be the customer's own or a different platform's.